**Helping marketplace searchers find a command**

To help users come across a Claude Code slash command while searching a marketplace for related functionality, its author can add searchable terms to the command file. They go in an HTML comment, for example `KEYWORDS: security, code-review, quality, validation, audit`. The suggestion appears under "Searchable keywords" in the marketplace-considerations reference, one of the reference files of the command-development skill in Anthropic's plugin-dev plugin.